To find which OAuth scope a Zoom API endpoint needs, a developer can look it up in a table that matches endpoints to granular scopes. These strings name a product, an action and a resource, separated by colons, with `:admin` or `:master` optionally added at the end. In `zra:delete:team:admin`, `zra` stands for Zoom Revenue Accelerator, `delete` is the action and `team` is the resource. That lookup is the granular-scopes reference shipped in the Zoom plugin's OAuth skill, inside Anthropic's knowledge-work-plugins repository on GitHub.